**The `system` prompt of a research worker**

A research worker's `system` prompt in Claude Managed Agents (beta) is kept narrow. It tells the worker, an agent that takes delegated questions from a coordinator, to answer exactly what was asked, search and read as much as needed, and report concisely with a source for every claim. In the Python SDK:

```python
worker = client.beta.agents.create(
    name="Web researcher",
    model="claude-haiku-5-5",
    system="Answer exactly the question you are given. Search and read as much as you need, then report concise findings with a source URL or file path for every claim.",
)
```